**The automatic breakpoint advances turn by turn**

An automatic cache breakpoint is one whose position the Claude API chooses after seeing a top-level `cache_control` field. It sits on the last cacheable block of the prompt. As user and assistant turns are appended, it moves forward with them, so each later request can reuse the prior conversation as a cached prefix. Application code does no marker bookkeeping, which is why automatic caching is the right default for multi-turn chat on models and platforms that offer it.